**Resuming an agent run that hit its budget (Claude Managed Agents)**

Picture a research agent that goes idle partway through a report because its budget was reached. The run is not over, but nothing other than a budget change or a budget removal gets it going again. Claude Managed Agents signals this state through `session.status_idle` with the `stop_reason` value `budget_reached`. The client still exits its event loop when it sees that value, under the general rule of breaking on every idle stop reason except `requires_action`.